A sales operations coordinator at a fitness equipment company wants her reps to start from ready-made formats, one for first contact with strangers and one for reviving leads that went quiet. Her concern is that prospects recognize a fill-in-the-blank email and delete it.

On Apollo's sales engagement platform, the pre-built formats are not fixed text. Anthropic's customer story about Apollo says that all of Apollo's pre-built sales messaging templates use Claude for dynamic content generation, which means the wording is written fresh instead of copied. That covers a cold outreach template for prospects the rep has never contacted as well as a re-engagement sequence for winning back attention. The stated aim is that each message feels personalized rather than templated.